**Pull request comments on a `compose.config.yaml` change**

A teammate proposes this edit to `compose.config.yaml`, the settings file that a self-hosted Claude Managed Agents server uses under Docker Compose:

```yaml
web_tools:
  allowed_domains:
    - example.org
  blocked_domains:
    - forum.example.org
git:
  allowed_hostnames:
    - git.example.org
  allowed_push_refs:
    - refs/heads/drafts
```

**Comment 1: this turns the web tools on.** The diff never mentions `web_tools.enabled`, which defaults to `false` and keeps `web_search` and `web_fetch` unavailable. That default becomes `true` as soon as any other `web_tools` setting is present, so the domain lists alone give agents both tools. Please write `enabled: true` explicitly if that is the intent.

**Comment 2: pick one list (blocking).** `web_tools.allowed_domains` names the only domains that agents can read through the web tools, and `web_tools.blocked_domains` names domains that no agent can read through them. Set one or the other, not both. Neither has a default value.

**Comment 3: `example.org` includes the forum.** A `web_tools.allowed_domains` entry covers its subdomains, so `forum.example.org` is readable once the blocklist is removed. To exclude it, list narrower domains such as `docs.example.org`. The Git list works differently: `git.allowed_hostnames` matches exactly, has no wildcards, and doesn't extend to subdomains, so `git.example.org` wouldn't admit `eu.git.example.org`.

**Comment 4: one branch or a family?** Entries in `git.allowed_push_refs` sit under `refs/heads/`. As written, `refs/heads/drafts` allows only the branch `drafts`. If agents should push to `drafts/intro` and `drafts/faq`, end the entry with a slash: `refs/heads/drafts/`. No entry can allow tag pushes or branch deletions, because the server always refuses a push that deletes a branch or changes anything other than a branch.